Error `-32602` (Invalid Params) is the response that SEP-2260 recommends for unassociated server requests in the Model Context Protocol (MCP). Under that proposal, created 2026-02-16, a client that receives a server-to-client request with no associated outbound request SHOULD reply with this error. The association requirement covers `roots/list`, `sampling/createMessage` and `elicitation/create`. It does not apply to `ping`, which either party MAY send at any time on an established session.